The manual accumulation pattern for Claude Managed Agents event deltas (beta) builds a live preview and then replaces it. On `event_start`, note the announced `id`. On each `event_delta`, append `delta.content.text` to the map entry at `(event_id, delta.index)` and render the running text. An entry is created by the first delta for its index. Once the buffered `agent.message` arrives, match it by `id`, discard the accumulated preview, and render the message's content.